# Decision guide: which Claude Opus 5.6 reference answers your upgrade question

Moving an application that calls the Claude API from Claude Opus 5.5 to Claude Opus 5.6 raises several separate questions, and Anthropic answers them in separate places.

| Your question | Where to look |
| --- | --- |
| How does the model differ from its predecessor? | "What's new in Claude Opus 5.6", which lists changes from Claude Opus 5.5 |
| Which parts of my code need editing? | The "Claude Opus 5.6 migration guide", which covers what to change in your code |
| What are the model IDs, limits, and prices? | The "Claude Opus 5.6" overview page |
| How should I adjust prompts for this model? | "Prompting Claude Opus 5.6" |
| Which techniques aren't tied to one model? | "Prompting best practices" |

The starting point matters. The what's-new page measures Claude Opus 5.6 against Claude Opus 5.5. The prompting advice uses the same baseline: keep the prompts you run on Claude Opus 5.5, and change them only where you see a behavior that the Claude Opus 5.6 prompting guide describes. If your prompts were written for a model earlier than Claude Opus 5.5, read "Prompting Claude Opus 5.5" first.

Code and prompts are two different jobs. Use the migration guide for code edits and the prompting guide for prompt edits.

The model-specific prompting patterns are meant for applications that call the API directly. Claude Code builds its own requests and prompts, so those prompts don't need to be added to Claude Code itself.